Project retention modes take priority over the account-wide mode on Amazon Bedrock's `bedrock-mantle` endpoint. That precedence is a pitfall when you set up zero data retention (ZDR) for customers' Claude requests: switching the account to `none` doesn't affect a project that has a mode of its own. Change every such project as well. If a project serves Claude Fable, don't change the mode and contact your Anthropic account team, and if it's set up for Enterprise Frontier Safeguards, ask that team first.